The daily risk commentary agent in Anthropic's guide "The AI investment firm" explains each morning's changes in risk and drafts the sign-off commentary. The guide gives it two further duties. When risk managers ask follow-up questions, the agent answers with the context of prior days. It also logs the reasoning behind everything it produces.